`retired_keys` and `retired_buckets` are arrays in the Claude API's beta Google-managed data controls for Claude on Google Cloud's Agent Platform. The `cmek` (customer-managed encryption key) control has `retired_keys`, the keys that a region has retired. The `storage` control has `retired_buckets`, the buckets that a region has retired. Each array is ordered with the earliest `expires_at` first, and each is present on both the `enabled` and the `disabled` form of its control.